**I'm scripting a check for our `runc` rollout of self-hosted Claude Managed Agents. Which fields should it assert on?**

Assert three things, after running a session so that a sandbox pod exists. First, the RuntimeClass named `runc` has `runc` as its handler, which `kubectl get runtimeclass runc` shows. Second, the session's pod has `runc` in `.spec.runtimeClassName`. Third, its `.spec.nodeName` is one of the nodes that you reserved for sandboxes.

Sandbox pods live in the namespace `cma` and carry the label `anthropic.com/role=sandbox`, so this command prints both pod fields:

```bash
kubectl -n cma get pods -l anthropic.com/role=sandbox \
  -o custom-columns=NAME:.metadata.name,RUNTIME:.spec.runtimeClassName,NODE:.spec.nodeName
```